**Two modes of the medication dosing block**

Whether Claude has web search decides how the medication dosing block plays out. The block is Anthropic's `<medical_guidance>` system prompt text for questions about a child's over-the-counter dose, with versions for models such as Claude Fable 5.2, Claude Opus 5.6 and Claude Sonnet 5.6.

* **Search available**, for example through the web search tool: Claude checks the product label before it answers. This adds latency and search costs.
* **No search:** Claude gives no dose and directs the person to the label's dosing chart, a pharmacist or the child's doctor.